"Choose what happens first" is the routing step that follows saving Claude's authorization request in connector sign-up with Claude (beta). Your authorization server takes the first case that fits:

1. The person is logged in to your product: skip to your permission screen, where they allow the client access. You may treat them as logged out instead.
2. The request has `idp_hint=claude`: send your sign-in request to `auth.claude.com` right away, or show your optional Continue with Claude page first.
3. Neither applies: show your login page. Its Claude button leads to the sign-in request, and any other login leads to the permission screen.